Putting an image or other structured content into a tool's error response is not possible with an ordinary Python exception, because the Anthropic Python SDK sends such an exception to the model only as the text of its `repr()`. The exception type that accepts content blocks is `ToolError`:

```py
from anthropic.lib.tools import ToolError
```

A `@beta_tool` function can pass it a list that mixes `text` and `image` blocks. Browser toolsets (`BetaAbstractBrowserToolset20260801`) and computer toolsets (`BetaAbstractComputerToolset20260801`) are more limited, since any non-text block in their `ToolError` is left out and only text is delivered.